**Pike's memo-based skill in a Claude project**

The skill that Anthropic product lawyer Mark Pike built from his own memos produced first drafts in his voice. A skill is a file of instructions, scripts and resources that Claude loads when relevant, and this one came from having Claude analyze ten of his recent memos. Anthropic's December 8, 2025 article on its legal team lays out the steps: Pike could upload a product roadmap into a Claude project, invoke the skill, and receive a first draft written the way he writes.